# Runbook: release gate for installing or upgrading an MCP tunnel stack

Run this gate before each install and each upgrade of a Claude Enterprise MCP tunnel. Anthropic's release workflow signs the Helm chart, the `tunnel-gateway` image (the proxy) and the `tunnel-client` image, but Helm, Argo CD and Docker ignore those signatures. The check is yours to make.

1. **Collect the values.** Copy the chart version and three digests, each starting with `sha256:`, from the MCP tunnel releases page. The registry is the wrong place to get them, since older signed releases pass the signature check too.
2. **Check the signing identity.** If it has changed, the releases page lists the replacement for `--certificate-identity-regexp`.
3. **Verify signatures and provenance.** Fill in the digests and run this with cosign 3 or later, in bash or zsh:

```bash
(
  set -- \
    --certificate-identity-regexp '^https://github\.com/anthropics/(mcp-gateway|tunnel)/\.github/workflows/publish\.yml@refs/heads/main$' \
    --certificate-oidc-issuer https://token.actions.githubusercontent.com
  for REF in \
    us-docker.pkg.dev/anthropic-public-registry/charts/tunnel@<chart-digest> \
    us-docker.pkg.dev/anthropic-public-registry/images/tunnel-gateway@<gateway-digest> \
    us-docker.pkg.dev/anthropic-public-registry/images/tunnel-client@<client-digest>
  do
    cosign verify "$@" "$REF" > /dev/null &&
      cosign verify-attestation --type slsaprovenance1 "$@" "$REF" > /dev/null &&
      echo "Verified $REF" || exit 1
  done
)
```

4. **Count the output.** Three `Verified` lines let you proceed. Anything less means the release is not deployed.
5. **Check forward proxy images.** If you built images for a forward proxy on some other release, build them again on the one you just verified.
6. **Reuse the values.** Put the same version and digests in place of the placeholders in the later deployment steps.